**Deriving report triggers from a live schema**

A TRES Finance organization can support reports that the tres-report-create skill, shipped in the TRES Finance plugin for Claude Code, has no table row for. The skill handles this in Step 1b by deferring to the `availableReportTypes` query, which lists every supported report, and by forbidding guesses. Claude reads the report's `exportType`, `entitiesType` and `llmDescription` there, selects a trigger query, inspects it with `introspect`, may request a template from `build_query`, and checks the result with `validate_query`. It then triggers with the four export parameters, plus timestamps only where the query exposes them, polls, fixes any error and re-triggers, and at `DONE` returns the link and records the recipe.

Four principles support these eight steps. First, the format is read and never invented: `exportType` becomes `exportFormat` verbatim. Second, each variable is declared with the type that `introspect` reports rather than a remembered one, which the skill credits with preventing 400 "used in position expecting type X" failures. As a sanity check, `outputFormat` is normally `ReportOutputFormat`, `currency` is `String`, `timestamp_*` variables are `DateTime` and list filters are `[String]`. Third, validation precedes execution, since `validate_query` finds mistakes in arguments, types and selections without leaving a junk report behind. Fourth, the first trigger is minimal, carrying just the export parameters, and error messages then indicate which extra filter the generator requires.

After a clean run to `DONE`, the recipe goes into the MCP `memory` tool: trigger query, `exportFormat`, working variable types and required filters. Claude also proposes to the user a new table row with the report name, `exportFormat`, trigger query and required params, which keeps the skill current.